**I assumed that using Claude for knowledge graph extraction means lots of made-up entities, and that deduplication boosts the scores. Is that what the Cookbook example showed?**

Neither happened in the sample run of the Claude Cookbook knowledge graph guide (published March 23, 2026), which used `claude-haiku-5-5` for extraction. Precision was perfect on both hand-labeled documents, so every extracted name matched the gold labels. Recall, the share of gold names found, was the weaker number:

| Document | F1 | Precision | Recall | Recall after resolution |
|---|---|---|---|---|
| Apollo 11 | 0.78 | 1.00 | 0.64 | 0.64 |
| Neil Armstrong | 0.55 | 1.00 | 0.38 | 0.38 |

Entity resolution, the step that merges name variants, left recall unchanged for both. Names still missed included "saturn v" for Apollo 11 and "purdue university" for Neil Armstrong.